**Sketch on the Claude Marketplace: An Overview**

The Claude marketplace carries a listing for Sketch at claude.com/marketplace/plugins/sketch. Its purpose is to connect Claude to Sketch's local MCP server, which is the part of Sketch that Claude connects to in order to work with a user's designs. Through that connection, users can explore their designs, organize their documents, generate code and export assets. The listing sums up the scope in three verbs: with the server, a user can "explore, edit and export" designs with Claude.

The word "local" describes where the server lives. The Sketch MCP server is built in to the Sketch Mac app, and it runs on the user's own device with any open document.

Two of the uses that the listing names start from design work that already exists. The first is exploration. According to the listing, users can explore designs and Libraries with Claude, compare code to components in Sketch, and fix the inconsistencies between them. The second is extension. The listing says that users can expand and iterate on existing designs with Claude, and it gives trying out new directions and generating alternative flows as examples. One use brings code and components into agreement, while the other produces variations on a design that a user already has.